**Running out of allowance in the middle of a report**

Halfway through a quarterly market analysis, Naomi hits the usage cap that her company set, and she wonders whether she has to track down an administrator's email address to get it raised.

She works in a Cowork project in Claude Desktop, which her organization deploys with its own model provider and with the project coordinator turned on. The cap is a spend limit, set by the organization in its Claude apps gateway. When she reaches it, a card in the chat says so, which makes the cause plain.

The request can be made from the same screen. A notice appears above the message box and lets her ask for more, so Naomi uses that notice without leaving the project.